**`profiles: ["setup"]` and the service that it marks**

`profiles: ["setup"]` labels one service in the reference Docker Compose file for a Claude Enterprise MCP tunnel: `setup`, the stack's setup component. That service runs the `tunnel-gateway` image, named in `PROXY_IMAGE`, with `/setup` as its entrypoint. Its `init` command carries seven flags.

```yaml
  setup:
    <<: *hardening
    image: ${PROXY_IMAGE:?}
    entrypoint: ["/setup"]
    command:
      - init
      - --api-url=https://api.anthropic.com
      - --output=dir:/data
      - --transport=relay
      - --tunnel-id=${TUNNEL_ID:?}
      - --tunnel-domain=${TUNNEL_DOMAIN:?}
      - --skip-token
      - --register-ca
    volumes:
      - ./data:/data
    profiles: ["setup"]
```